The Wix plugin's listing in the Claude marketplace suggests six example prompts for developing a Wix CLI app:

- "Create a dashboard page for managing customer orders"
- "Add a backend API endpoint for handling form submissions"
- "Build a site widget that displays a product carousel"
- "Add a service plugin for custom shipping rate calculations"
- "Set up a data collection for storing user reviews"
- "Create a dashboard modal for editing product details"

Each prompt names a kind of component and the job it should do.